A team adopting Anthropic's On-Call Kit (anthropics/oncall-kit on GitHub) gets its actual playbook for CI runner failures from its own past incidents, drafted by the `oncall-setup` Mine phase. To show what that draft looks like, the kit ships a sample with made-up content from its "webshop-CI" universe. If runner infrastructure is not a failure class that the team's on-call handles, the sample should be deleted. The sample is found at `skills/triage/references/runner-infra.md`.